# What the `setup` service needs from the host in a Claude Enterprise MCP tunnel

The `setup` service of a Docker Compose MCP tunnel can create the proxy's server certificate and its certificate authority (CA), and add the CA with an Owner's setup token through the tunnel certificate API, which is in beta. Four things on the host support it.

1. **A deployment directory.** `mcp-tunnel` holds `.env`, `docker-compose.yaml`, a `config` folder (`mcp-proxy.yaml`, `tunnel-client.yaml`) and a `data` folder, and later commands run from inside it. If a stack already runs from a directory of that name, use a different install name. Otherwise, its containers are replaced and its files can be overwritten.

2. **An output folder.** `sudo install -d -m 0700 -o 65532 -g 65532 data` creates it for the IDs in `user: "65532:65532"`. The service mounts it as `./data:/data` and writes there.

3. **An image address.** `setup` runs `tunnel-gateway`, taken from `PROXY_IMAGE`, normally `us-docker.pkg.dev/anthropic-public-registry/images/tunnel-gateway@<gateway-digest>`. Its companion, `TUNNEL_CLIENT_IMAGE`, is `us-docker.pkg.dev/anthropic-public-registry/images/tunnel-client@<client-digest>`. Substitute your copies' addresses if the release was copied to a private registry.

4. **A forward proxy address, only where the network has a forward proxy.** Give `setup` a new `environment` key containing a line like `HTTPS_PROXY: http://proxy.example.corp:3128`. The only other service that gets this line is `tunnel-client`. There is nothing to add for `setup` if you deleted it to use your own server certificate.

The service itself is declared under `profiles: ["setup"]` with `entrypoint: ["/setup"]`. Its command is `init`, followed by `--api-url=https://api.anthropic.com`, `--output=dir:/data`, `--transport=relay`, `--tunnel-id`, `--tunnel-domain`, `--skip-token` and `--register-ca`.